**Lumnia: finding outside counsel from Claude**

Lumnia is a plugin in the Claude marketplace for users who want legal help from law firms. Its listing on claude.com names three things a user can do with it in Claude: draft legal requests, shortlist law firms and compare the proposals from those firms.

A legal request, in Lumnia's terms, is also called an RFP, short for request for proposals. It is what the user prepares for law firms, and the firms' proposals are what the user later weighs against one another.

Invitations to law firms can travel by either of two routes. The first is Lumnia itself. The second is a mail tool that the user has connected, with Outlook given as the example, and this route carries a condition: the plugin uses it only with the user's approval. Whichever route the invitations take, the engagement is confirmed in Lumnia.

Two components come with the plugin. One is a connector, itself named Lumnia, that connects to mcp.lumnia.com. The other is called lumnia-requests. The listing shows both under the heading "What's included," below a button labeled "Add to Claude."

The work is therefore divided by place. Drafting, shortlisting and comparing happen in Claude, invitations go out through Lumnia or an approved mail tool, and confirmation belongs to Lumnia.